The `bar-prep-questions` skill in the law-student plugin of Anthropic's claude-for-legal repository sends students to the NCBE, the developer of the NextGen Bar Exam, as the authority on exam format and subjects. Each jurisdiction's exam format, including whether a state has moved to NextGen, is listed at https://www.ncbex.org/ under "Exams". The NextGen subject outline is at https://www.ncbex.org/exams/nextgen. For the traditional Uniform Bar Exam (UBE), the MBE and MEE subjects are at https://www.ncbex.org/exams/mbe and https://www.ncbex.org/exams/mee.